The agentic software development lifecycle (SDLC) in Anthropic's 2026 Agentic Coding Trends Report has eight stages, each with a timescale. First a person expresses intent (minutes), then the agent understands it (seconds), implements it (minutes), and tests and documents the work (minutes). Human review follows (minutes to hours), then deploy and ship (minutes). The last two stages are monitoring and observability (continuous) and learn and iterate (ongoing).